**Amendment 6: a positive definition of `isTable`**

Amendment 6 of the run1-toml difference report, in Anthropic's code-migration-kit-with-claude-code repository, concerned `isTable`, the check in the TypeScript port of toml 0.10.2's encoder that decides whether a value is a table. The migration inventory phrased it as an exclusion list. The amendment proposed replacing that with a positive definition, which it called the faithful image of Python's `isinstance(x, dict)`:

```
Object.getPrototypeOf(v) === Object.prototype || proto === null
```

It also proposed assigning `isTable` a home module, since its semantics had been specified but its location had not.